**Why can't I see the HIPAA compliance card in the Claude Console?**

*I'm on Claude Models on Google Cloud (Anthropic managed). HIPAA readiness is supposed to be available, yet there's no card for it.*

Check three requirements for enabling HIPAA readiness in the Claude Console on this offering:

- Your organization has active negotiated pricing with Anthropic.
- Your organization doesn't have a zero data retention (ZDR) arrangement.
- You open the Claude Console with the `roles/claude.admin` role.

Timing can also explain it. After negotiated pricing takes effect, the **HIPAA compliance** card can take a day or more to appear, so a recent pricing change may just need some time. If your organization doesn't meet the requirements, or the card is still missing after the wait, contact your Anthropic account representative or the Anthropic sales team at https://claude.com/contact-sales.